**We have two years of project files in Claude Enterprise and recently turned on CMEK. What happens to the search index for all that older material?**

It stays under Anthropic's key for now. Content indexed before your customer-managed encryption key (CMEK) took effect remains there until the content is updated or deleted. When someone updates an existing chat or project file after the key is in effect, that item is indexed under your key.

One consequence catches admins out: revoking your key doesn't lock the older index. Also remember that the key takes effect up to a day after you add it, so the dividing line is that moment, which may be later than when you finished setup.